**Worked example: five dependencies in a hosted service**

Suppose a team building a managed SaaS product runs the `/oss-review` skill from the ip-legal plugin in Anthropic's claude-for-legal repository:

```
/ip-legal:oss-review ~/code/my-project/package.json
```

The five packages below are hypothetical, and each is rated by the skill's severity scale.

**Package A is under AGPL-3.0.** AGPL is strong copyleft, and a SaaS deployment triggers it. The rating is 🔴 Critical, just as GPL would be in a distributed binary.

**Package B is under SSPL.** The skill lists SSPL with BUSL, Commons Clause, Elastic License and Confluent Community as non-OSI licenses posing as open source, and says to read the license rather than trust GitHub's "open source" badge. SSPL while building a managed service is the skill's own example of a license that actually conflicts with the business model, so this is 🔴 Critical. If an earlier version was permissive and the current one is source-available, the version pin matters.

**Package C has no determinable license, and the product depends on it.** It is classified "needs review," never permissive by default, since an unclassified dependency should stop a ship decision rather than slip through. Because the package is load-bearing, it rates 🔴 Critical.

**Package D is under MIT, with attribution not yet wired into the build.** A permissive license with a gap such as a missing NOTICES file, or a LICENSE missing from the distribution, is 🟡 Medium.

**Package E is permissive but pulls in a copyleft dependency of its own.** This is transitive copyleft. Where it may or may not trigger depending on how the library is consumed, the rating is also 🟡 Medium.